Protocol writers may keep the statistical subsections to a summary when a separate document will carry the extra detail, for example fuller analysis populations and an overview of statistical strategies. A formal version of that document should be finished before the database is locked and the study data are unblinded. The NIH/FDA template in Anthropic's clinical-trial-protocol skill calls it the Statistical Analysis Plan (SAP) and asks every protocol to say whether a formal one will exist.